The `ExpiresInSeconds` value on `FileUploadParams` is decided once, when a file goes to the Claude Files API. Its countdown begins at the upload, and the value cannot be changed afterwards. After the countdown ends, any message that references the file fails. In the Anthropic C# SDK (12.41.0 or later, no beta header), this upload expires 12 hours after it is made:

```csharp
FileMetadata shortLived = await client.Files.Upload(new FileUploadParams
{
    File = new BinaryContent
    {
        Stream = File.OpenRead("agenda.pdf"),
        FileName = "agenda.pdf",
        ContentType = new("application/pdf"),
    },
    ExpiresInSeconds = 43200,
});
```

Expiry is not a guaranteed-deletion control.